**`/ultrareview` changes in Claude Code 2.1.277**

`/ultrareview`, a review command in Claude Code, changed in version 2.1.277 on September 18, 2026. In non-interactive sessions it began refusing when the repository had no base branch or shared history. Its handling of cases with nothing to review also improved: the messages said which case applied and offered a command that reviews the latest commit. A new repository's first commit was reviewed in full.